**A GitHub App problem that blocks a thread before it begins**

If the Claude GitHub App is missing from a repository, has been suspended, or has no link to the GitHub account you connected, a Claude Code project can't reach that repository. The failure surfaces early, ahead of the thread that Claude would start for the task. What you see is "Couldn't start the session — Claude doesn't have GitHub access to this project's repository". Projects, where Claude runs related tasks as parallel threads, are a public beta for Pro, Max, Ultra, Team, and Enterprise users.